**Replacing a webhook endpoint's signing secret in the Claude API**

Swapping out the signing secret of an organization webhook endpoint takes effect at once in the Claude API: the previous secret stops working immediately. Its replacement appears only in the response to the call that generated it, and no other response returns it. That call is a `POST` to the endpoint's path with `regenerate_signing_secret` added at the end:

```
POST /v1/organizations/webhooks/{webhook_endpoint_id}/regenerate_signing_secret
```

The beta organization Webhooks API names it Regenerate Organization Webhook Endpoint Signing Secret.